A recruiting tool drafts job postings through the Claude API, and a shared helper stamps the same effort level onto every request. When the developer tests the next cheaper model tier, the helper carries that fixed level along.

That is the wrong starting point for the test. Effort is the setting that trades cost for intelligence, and both its default and its supported range vary by Claude model. A level hardcoded for the old model may not be the new tier's default, and may not be one that the tier supports.

After dropping a tier, the developer confirms which effort levels the target supports, resets effort to that tier's own default, and sweeps down from there against the eval, one notch at a time. If the cheaper tier has no `effort` support at all, there is nothing to sweep: it is evaluated at its single default only.